A freelance translator spends most of her day in a word processor and a mail program, and her wrists ache by afternoon. She wonders whether she could speak her text instead of typing it, without copying it over from a separate chat window.

On December 17, 2026, the Claude changelog announced quick write, a voice feature that was rolling out in beta. Quick write lets a person dictate with Claude into other apps on their computer. It addresses the translator's problem because what she says is typed where her cursor is. She places the cursor in the app she is already working in, speaks, and the words appear at that spot. The feature is part of Claude Desktop for macOS, Windows, and Linux (X11).